**No error about foreign thinking blocks after a fallback**

*Claude Fable 5.1 declined and `claude-opus-5` answered instead. The history had thinking blocks and nothing complained, so I take it Opus 5 picked up where Fable's reasoning left off?*

It didn't. No permitted fallback model can read the thinking of the model that declined, so Claude Opus 5 answered without Claude Fable 5.1's reasoning.

The silence is expected behavior. When a model can't read a thinking block, the Claude API drops that block, returns no error and doesn't bill you for it. You also had nothing to clean up if you used server-side fallback or client-side fallback, because both take care of earlier `thinking` and `redacted_thinking` blocks for you. Those blocks become your responsibility only when you write the retry yourself.